`remove_thinking_blocks()` is a Python helper in the Claude Cookbook recipe "Session memory compaction" that strips `<think>...</think>` blocks from text and returns the cleaned text along with what it removed. The traditional compaction example runs it on the generated summary, since those blocks are not needed in session memory. It then makes a rough estimate of the summary's size: output tokens minus the removed character count divided by 4.

```python
self.summary, removed_text = remove_thinking_blocks(
    response.content[0].text
)
approximate_summary_tokens = response.usage.output_tokens - round(
    len(removed_text) / 4
)
```